**Q: My plugin's scan never came back with a pass or a fail. Do I wait it out, or is something broken on my end?**

The plugin's page answers that. When Anthropic's directory can't fetch a commit, or a scan ends without a result, open the plugin from **Submissions** in the developer portal at claude.ai/directory/manage. The page says whether the directory retries on its own or whether something in your GitHub repository needs fixing. If a fix is needed, make it in the repository, then select **Check for new commits** on the plugin's page to run the scan again. That button applies after any fix.